**If it's `public` in C#, isn't it covered by SemVer?**

*A code review argument. My colleague flagged a call into one of the Anthropic C# SDK's helpers because no documentation mentions it. I say anything the compiler lets me call is protected until the next major release. Who's right?*

Your colleague is. Being accessible doesn't make a member part of the supported surface. The `Anthropic` NuGet package generally follows Semantic Versioning (SemVer), yet it allows backward-incompatible changes in minor versions for library internals that are technically public but not intended or documented for external use. If that helper is such an internal, a minor upgrade can change it and break your call. Prefer documented pieces such as `AnthropicClient`, `MessageCreateParams` and `client.Messages.Create`, and retest any dependency on internals whenever you take a minor version.